`password`, written entirely in lowercase, is the field name that `client.join` takes for the meeting password in Zoom Meeting SDK Component View for the web. The spelling `passWord` is wrong in this view. The Zoom plugin's "Custom Meeting UI (Web)" guide lists using the wrong password field name for the view as a common failure point.

```javascript
await client.join({
  signature,
  sdkKey,
  meetingNumber,
  userName,
  password,
});
```